`forceRemoteSettingsRefresh` is a Boolean managed setting in Claude Code, with a default of `false`. When it is `true`, CLI startup is blocked until Claude Code has freshly fetched server-managed settings, and a failed fetch makes Claude Code exit instead of continuing with cached settings or none. Two cases are not blocked. A session that doesn't fetch server-managed settings starts without waiting, and the `claude auth` subcommands are exempt, so users can re-authenticate when expired credentials are the reason the fetch fails.

```json managed-settings.json
{
  "forceRemoteSettingsRefresh": true
}
```